**My Claude Code plugins live in a private git repo. Where in `marketplace.json` do I put the access token so users can pull them?**

There's nowhere to put it: no marketplace field holds a git token. For a marketplace or plugin hosted in git, access follows each user's own git setup, so users need access to the repository from their own machines.

Plugins with an `archive` source, which are downloaded from an archive URL, have another option. Their entry can set `headers`, or `headersHelper`, a command that prints a JSON object of string values used as headers. Claude Code drops request-routing and client-identity names such as `Host`, `Cookie`, and `X-Forwarded-*` from an entry's headers and command output, and keeps authentication names such as `Authorization`.